An IT trainer is preparing a short guide for staff at an engineering firm that uses Claude Enterprise. Some employees work in a browser and others use the installed app, so she needs to know who gets the new single page for skills and connectors, and whether anyone has to enable it first.

Anthropic's changelog entry of December 7, 2026 answers both points about the Plugins page. As of that announcement, the page was rolling out to Enterprise plans in the web and desktop apps, which covers both groups in her guide. It is also on by default, so her guide needs no step for switching the page on. She can describe it as a rollout that was in progress on December 7, 2026.